**Questions and answers: the `budget` field on Claude Managed Agents sessions**

Claude Managed Agents is in beta (header `managed-agents-2026-04-01`). A session is one instance of an agent inside an environment, and it can be given a spending cap. On Amazon Bedrock, some session features don't apply, so check Bedrock's differences first.

*Is a budget required?*
No. `budget` is an optional object in the request that creates the session.

*What does the cap measure?*
It measures list cost. Everything the session consumes is priced at public list rates, and those prices add up to a running total. When the total reaches `max_list_cost`, the session issues no new model requests. The budget is a hard ceiling.

*Which budget types exist?*
There is one: `type` is always `limit`.

*What goes inside `max_list_cost`?*
It holds an `amount` and a `currency`. The object is named `maxListCost` in the Java and PHP SDKs and `MaxListCost` in C# and Go.

*Can the cap be set in euros?*
Not at present. `USD` is the only currency currently supported.

*How is five dollars written?*
It is written as `"500"`. The `amount` counts whole US cents, so `"125"` means $1.25 and `"5"` would mean five cents.

*Why is the amount in quotes?*
The API takes a string instead of a number so that floating-point rounding never touches the value.

*A session is already running with no budget. Can one be added now?*
No. Creation is the only moment at which a budget can be attached. A session that was created with a budget can have it changed or removed later, but a session created without one can't gain one.